**An `approve(event)` function for Claude Managed Agents in Ruby**

`approve(event)` is an example name for a function you write yourself. It decides the fate of a paused tool call in a Managed Agents (beta) session, either by asking a person or by applying your own rule. Its return value selects the `result` of the `user.tool_confirmation` event that answers the call. If the run is unattended, that result should be `"deny"`.

```ruby
client.beta.sessions.events.send_(
  session.id,
  events: [{
    type: "user.tool_confirmation",
    tool_use_id: event.id,
    result: approve(event) ? "allow" : "deny"
  }]
)
```